**Design note: choosing the turn for an advisor tool nudge**

*Context.* The advisor tool (beta, Claude Messages API) gives an executor model access to a higher-intelligence advisor model. An application can send a nudge, a user message reminding the executor to consult the advisor. In Anthropic's example loop, `NUDGE_TURN` names the assistant turn before which the nudge goes in, provided the advisor has not been called.

*Why the default is 2.* By then the executor has typically got its bearings on the task without having committed to a plan.

*Why the value matters.* Executors tend to act on the reminder at once. When Anthropic tested a nudge at turn 2, the share of nudged attempts that called the advisor immediately was 74 percent for Sonnet and 98 percent for Claude Haiku 4.5. The nudge turn therefore strongly influences when the call happens.

*Risk.* A call made before the executor has read the problem or gathered context can crowd out a later, better-timed one. Anthropic's turn-2 results differed by workload:

| Workload | Result of nudging at turn 2 |
| --- | --- |
| First advisor call normally at turn 7 or later | Correlated with task performance falling 3 to 4 percentage points |
| Browse workload, 86 percent baseline call rate | More advisor use, with task performance unharmed |

*Decision.* Run the executor without a nudge and log the turn of its first advisor call, visible as a `server_tool_use` block named `advisor`. Where the executor already calls reliably, usually from turn N onward, configure `NUDGE_TURN` above N so that its own timing takes precedence.